**Glossary: sandbox paths and fields in Claude Managed Agents**

The terms below apply to file handling in Claude Managed Agents, a beta feature that uses the `managed-agents-2026-04-01` header. They describe files uploaded through the Files API; Amazon Bedrock sessions get files without that API.

**File resource.** An entry in a session's `resources` array (`Resources` in C# and Go) with the type `file` and the ID of an uploaded file. It causes a copy of that file to be mounted in the sandbox.

**Mount path.** The optional field of a file resource that chooses where the copy goes. Its name varies by SDK language:

| Spelling | Where it applies |
|---|---|
| `mount_path` | The default, as in Python |
| `mountPath` | Java and PHP |
| `MountPath` | C# and Go |

The value should begin with `/`. It is nonetheless interpreted beneath the uploads directory, so `/data.csv` resolves to `/mnt/session/uploads/data.csv`.

**Default location.** Where a file goes when its resource has no mount path: `/mnt/session/uploads/<file_id>`. In that case, make sure the uploaded file has a descriptive name so the agent can identify it.

**Uploads directory.** `/mnt/session/uploads/`, the inbound side of the sandbox. Everything a developer mounts arrives here, with or without a mount path, as a read-only copy.

**Outputs directory.** `/mnt/session/outputs/`, the outbound side. The agent writes to it, and those files are then exposed through the Files API, scoped to the session that produced them.